The running-call check is a step in compacting a message thread (an append-only conversation the Claude API stores) that uses threshold compaction (beta) together with async tools. Perform it for every response containing a `compaction` block, after you have inspected the block's `content` and before you send the create request that would start a new thread from the summary. Scan your own record of all messages sent on the thread, the request that reached the trigger included, for any call whose latest `tool_result` shows `status: "running"`.